Claude Fable 5 was tested by Hebbia, an AI platform for institutional finance, on a run through Hebbia's agent system, which uses the tools of Hebbia's chat product for open-ended, multi-source analysis. According to a claude.com article dated July 13, 2026, the model held every part of a multi-part request at once, answered all of the parts, and cited each answer back to its source. It tracked complex queries that prior models kept dropping.